**East and west clusters with matching `iss` claims**

Picture two on-premise Kubernetes clusters, east and west, whose tokens both name `https://kubernetes.default.svc.cluster.local` as issuer. That address isn't reachable from the public internet, so each cluster's signing keys (JWKS) are supplied inline for Workload Identity Federation with the Claude API. The keys should not be combined in one registration. East's JWKS becomes one federation issuer and west's becomes another, and rules written for east's workloads reference east's issuer alone, with west handled the same way. This is the practice of scoping inline-JWKS issuers to one cluster.